A travel-booking company wants its infrastructure pipeline to configure Claude access for every new microservice with no person involved. The DevOps lead looks for a way to have the pipeline grant itself admin rights on its first run.

Claude's Workload Identity Federation (WIF) doesn't allow that first step to be automated. To manage WIF through the Admin API, a CI workload needs a federation rule with `oauth_scope: org:admin` whose target is a service account with `organization_role` set to `admin`. A person must create that rule in the Claude Console, because handing a workload organization-admin access is meant to be a deliberate human action.

The manual work happens once for each organization. After that single rule exists, the trusted pipeline can manage federation issuers and every workspace-scoped federation rule through the Admin API, which puts the rest of the federation configuration under infrastructure as code.